"Stop babysitting your agents" is a session in Code with Claude, listed on its own page on claude.com. Its subject is the set of workflows that Claude Code engineers rely on to get the most out of the agent, presented as a walkthrough. The session's description opens with the line "Stop babysitting your AI and start orchestrating it," which frames the content as a shift from babysitting an AI to orchestrating it.